# Troubleshooting: the primary agent goes quiet after a child thread is interrupted

**Applies to:** multiagent sessions in Claude Managed Agents (beta, header `managed-agents-2026-04-01`), where each agent works in its own session thread.

**Symptom.** The primary thread's agent delegated a task to a subagent. You stopped that subagent's thread from the Python SDK, and the primary agent hasn't started another turn since:

```python
client.beta.sessions.events.send(
    session.id,
    events=[{"type": "user.interrupt", "session_thread_id": thread.id}],
)
```

**Cause.** A child thread normally reports to the primary thread's agent when its turn ends. An interrupted child skips that report. A primary agent that is waiting on this child begins no new turn until some other input arrives.

**Checks.**

1. Confirm that the event carried `session_thread_id`. Without it, `user.interrupt` applies to every non-archived thread, so the primary thread was interrupted too.
2. See whether other threads are active. Add `?statuses[]=running` to the thread list request. To include idle threads, repeat the parameter as `?statuses[]=running&statuses[]=idle`, or omit it to get every status.
3. Read the session `status` with care. It aggregates all agents, so `running` means only that some thread is `running` or that a running workflow run is keeping the session in that state, which can happen while none of its threads works. It doesn't prove that the primary agent has resumed. The value `idle` appears when no thread is working and one waits on your client.

**Fix.** Send the session a `user.message` that tells the primary agent how to continue. If another subagent is still working, its report also counts as new input and lets the primary agent start a turn.